`zoom-video-sdk-unity` is a skill in the partner-built Zoom plugin for Claude, kept in the anthropics/knowledge-work-plugins repository on GitHub. Its file sits at `partner-built/zoom-plugin/skills/video-sdk/unity/SKILL.md`. The skill's subject is Zoom Video SDK for Unity wrapper integrations, and its instructions say to use it when building Unity apps that integrate the Zoom Video SDK wrapper APIs.